The day count of `dispatcher.retentionDays` applies to self-hosted Claude Managed Agents on Kubernetes, where it bears on how long an idle session keeps its `/workspace` files. Pausing an agent sends the count back to zero in one case only: the dispatcher recorded the pause. Without that record, the days don't restart, and idle time can continue to build up throughout the pause. An administrator can reset the idle time directly by sending each idle or `paused` session an update session request with no changes, at `paused` and just before unpausing.